**Writing as if already published: the content rules of claude-code-playground**

The `CLAUDE.md` file in Anthropic's GitHub repository anthropics/claude-code-playground holds instructions for Claude's work there, and it opens with a premise: "This repository is destined to be public. Treat every file as if it were already published." The rule covers every file in the repository, which is a collection of Claude Code setups, skills and demos from Anthropic's DevRel team. Several other instructions in the file govern what may be written there.

The first concerns names and internal material. Only publicly available models may be referenced, and only by their public names. Seven kinds of content must never be added:

- internal codenames
- go-links
- internal hostnames
- Slack links
- internal document links
- customer data
- internal metrics

The second concerns tone and commitments. Prose is to be plain and concise. Because entries are shared as-is, they must not promise support or maintenance. The README tells readers the same thing from their side: the repository is not an official Anthropic product, and entries come with no support and no guarantee that they still work.

The third concerns commit messages. Claude is told not to add attribution trailers, the lines at the end of a commit message that credit an author or tool, and not to add model identifiers. The model rules therefore differ by location. A file may mention a publicly available model by its public name, while a commit message in this repository carries no model identifier.